**Q: I assumed the scenarios in Anthropic's Agent SDK workshop were all business stuff like emails and sales. Nothing there for an on-call engineer, right?**

There is one built for you: `sre-agent/`. It sits in the `02-breakouts` part of the `anthropics/agent-sdk-workshop` repository, where each breakout has you assemble an agent from pre-built tools and sub-agents.

In `sre-agent/` the use case is incident investigation, runbook execution and deploy correlation. It suits people who work on observability, infrastructure or platform reliability. The tools read from mock JSON in the breakout's `data/` directory, and you control the agent by choosing components and tuning the system prompt in `config.py`.